Claude Desktop v1.52386.0 (2026-09-10) brought two changes involving Chat and Cowork to third-party (3P) deployments. Hooks from organization plugins started running in Chat as well, as they already did in Cowork. App launch also changed: the home composer opened on whichever of Chat or Cowork mode was used last, where earlier versions always opened Cowork first.